Moving an invoice extraction job from the Claude API to a cloud platform raises the question of whether schema-following JSON is offered there. It is, with stable status, on Amazon Bedrock, Amazon Bedrock (bedrock-runtime), Claude Platform on AWS and Microsoft Foundry, and on both variants of Claude Models on Google Cloud, Anthropic managed and Google managed. The Claude API itself makes seven. The name to look for on each platform is structured outputs.